**Upgrading the main model but not its consultant**

A podcast studio's show-notes agent pairs two models: one writes, and another is consulted for guidance through the advisor tool, which is in beta. Both roles were filled by Claude Sonnet 5.5. The developer decides to upgrade cautiously, moving the writer to Claude Sonnet 5.6 and keeping the familiar model in the consulting role. Requests now return a 400 error.

The pairing itself is the problem. The advisor tool accepts fewer advisors on Claude Sonnet 5.6, and a request to Claude Sonnet 5.6 returns a 400 error if the advisor is Claude Sonnet 5.5.

The fix is to switch to a supported advisor. Claude Sonnet 5.6 itself is one, so `claude-sonnet-5-6` can serve as both the main model and the advisor. Since the switch alters the tool setup, it should go into new conversations.